**Four action patterns compared**

An action in the email-agent demo of Anthropic's claude-agent-sdk-demos repository is an email operation that runs when the user clicks a button in chat. Its handler works through a runtime object named `context`. The demo's action-creator skill describes four common patterns for handlers.

| Pattern | Starts from | AI call shown | Finishes by |
|---|---|---|---|
| Send email to a specific recipient | The action's parameters | No | Returning the result |
| Bulk email operation | A search | No | Returning a count |
| AI-powered email processing | One email fetched by ID | Yes | Returning a summary |
| Email forwarding with enhancement | One email fetched by ID | Yes | Labeling the original |

The first pattern fills a template string with the action's parameters to compose the body, then sends it with `context.sendEmail({ to, subject, body })`.

The bulk pattern searches, filters and applies an operation to every email. In the skill's example, `context.emailAPI.searchWithGmailQuery(query)` finds the emails, a loop runs `await context.archiveEmail(email.messageId)`, and the returned message reports how many were archived.

AI-powered processing retrieves a message with `context.emailAPI.getEmailById(emailId)` and passes a prompt to `context.callAgent({ prompt, maxTokens })`. The handler acts on the analysis, for example through `context.sendEmail`, and returns a summary.

Forwarding with enhancement begins the same way, with a fetch and a `context.callAgent` analysis. It differs in what it sends and in its last step. The forward's subject is prefixed with the priority, and its body holds the AI analysis followed by the original email. The handler then marks the original with `context.addLabel(emailId, "FORWARDED")`.